A founder of a business-software startup knows what she wants from advertising: more product demos booked, without paying too much for each prospect. She has no patience for the settings screens of ad platforms. The Adspirer plugin on the Claude marketplace is described as creating campaigns through conversation rather than dashboards. Its listing gives an example close to her goal: an objective such as "more demos under a $50 cost-per-lead" gets turned into well-structured campaigns. Cost-per-lead is the amount spent for each prospect acquired. So she would state her objective in plain words, with her cost ceiling, and let Adspirer build the campaign structure from it instead of assembling it screen by screen.